**Q: If I add `/etc/hosts` to `ignoreViolations` in my Python Agent SDK sandbox settings, commands can then access that file, correct?**

They can't. A matching access is still blocked, and the setting only leaves the violation out of the sandbox's violation report.

`ignoreViolations` takes a `SandboxIgnoreViolations` value, which has the type `dict[str, list[str]]`. Each key matches part of a command, or is `*` to match every command. Each value lists text to match in a violation line.

```python
sandbox = {
    "enabled": True,
    "ignoreViolations": {"*": ["/etc/hosts"]},
}
```

With this configuration, violations that mention `/etc/hosts` are hidden from the report whichever command caused them. Use the setting to quiet violations that you expect, and not as a way to grant access.